**Creating new PDFs and reading scanned ones**

When a new PDF has to be generated, the research-agent demo's `pdf` skill in Anthropic's claude-agent-sdk-demos repository offers a choice between Canvas and Platypus, and its quick reference table names the library providing both, reportlab, as the best tool. A scanned PDF calls for optical character recognition (OCR) instead. The document must be turned into images before recognition runs, and the table's pick for that task is pytesseract.